**Q: With Claude prompt caching, can I control which parts of my prompt get cached, or is it all decided for me?**

You can control it. Prompt caching on the Claude API reuses a cached prompt prefix from a recent request to cut processing time and cost, and there are two ways to set it up. With explicit cache breakpoints, you put `cache_control` on individual content blocks, which lets you choose exactly what is cached. Automatic caching uses a single top-level `cache_control` field: the breakpoint lands on the last cacheable block and moves forward as the conversation grows. Since you want to pick the cached content yourself, use explicit cache breakpoints and mark the blocks directly.